Moving a Terraform configuration from Claude Models on Google Cloud (Anthropic managed) to Claude Platform on AWS calls for a check on deployments and rate limits. The Anthropic Terraform provider offers those types on the Google Cloud platform, but they are absent from the set usable on Claude Platform on AWS. The types to look for are the beta resource `anthropic_beta_deployment` and two data sources, `anthropic_rate_limits` and `anthropic_workspace_rate_limits`.